**I'm about to create a GKE cluster for self-hosted Claude Managed Agents. Which options must it have so the sandboxes work?**

Pick Kubernetes 1.30 or later, then cover three cluster requirements. Each has a Google Kubernetes Engine (GKE) equivalent:

| Requirement | On GKE |
|---|---|
| The Agent Sandbox controller | The Agent Sandbox add-on |
| Nodes that run gVisor | A GKE Sandbox node pool |
| A network plugin that enforces NetworkPolicy | Dataplane V2 or Calico |

Note the wording of the last row: the plugin has to enforce NetworkPolicy, and on GKE either of the two named choices does. If you later deploy on another kind of cluster, the install steps stay the same, while the cluster prerequisites and a few chart values differ.